An operations analyst zips what she believes is her team's plugin collection and submits it for a trial check before it goes to claude.ai. The result counts zero plugins, although she expected six.

She called Validate Plugin Marketplace Archive (`POST /v1/organizations/plugin_marketplaces/validate_archive` in the Claude API), and three fields of her report match the endpoint's example response:

```json
{
  "manifest_error_code": "marketplace_sync_manifest_not_found",
  "total_plugin_count": 0,
  "valid": false
}
```

`manifest_error_code` is the stable identifier for `manifest_error`, which is set when nothing could be validated. `total_plugin_count` is 0 when `marketplace.json` could not be read. This code is not among those that call for a later retry, so she reads `manifest_error` for what to fix. The marketplace contents belong at the zip's root or inside one wrapping folder. Access is limited to Claude Enterprise organizations, excluding Claude Platform (Claude Console) organizations and those with HIPAA readiness enabled.